An agent that acts while its user is away has to know when to stop and ask, Anthropic says. Its answer is an approval card, a prompt kept outside the model so that no content the agent reads can respond to it. Ahead of steps like a payment, a deletion or a potentially sensitive message, the user is meant to see what the action is, where it is going and what it contains, with every recipient listed. The agent then holds until approval comes. This is the approval flow designed for Claude Duet.